**What regex pulls a multi-line plan out of `<plan>` tags in a Claude Agent SDK agent's text?**

The Claude Cookbook chief of staff notebook prompts its plan mode agent (`permission_mode="plan"`, which plans without executing) to wrap the plan in `<plan></plan>` tags, then extracts it in Python like this:

```python
import re

def extract_plan_from_text(text):
    match = re.search(r'<plan>(.*?)</plan>', text, re.DOTALL)
    if match:
        extracted = match.group(1).strip()
        if len(extracted) > 200:
            return extracted
    return None
```

The `re.DOTALL` flag lets the match span lines, and `match.group(1).strip()` takes the text between the tags without surrounding whitespace. The function returns `None` if the tags are missing or the content is empty. The 200-character check also rejects trivial matches, so handle `None` by trying another place where the plan may have landed, such as a Write tool call.